A print shop's order assistant is supposed to alert the shift lead whenever the agent is waiting for a go-ahead on a tool call. The alert never fires. In the Java code, the call's permission value is compared against a bare constant.

Claude Managed Agents marks a paused call through its evaluated permission, the outcome of the permission check for that call. With the Anthropic Java SDK, compare `call.evaluatedPermission()` to the `ASK` value wrapped in an `Optional`, and use `equals`:

```java
import com.anthropic.models.beta.sessions.events.BetaManagedAgentsAgentEvaluatedPermission;
import java.util.Optional;

var ask = Optional.of(BetaManagedAgentsAgentEvaluatedPermission.ASK);

var call = event.asAgentToolUse();
if (call.evaluatedPermission().equals(ask)) {
    // paused: collect a decision and send a confirmation for call.id()
}
```

A match means the policy was `always_ask`, or `auto` with no determination. Run the accessor only after `event.isAgentToolUse()`, and apply the same comparison to `asAgentMcpToolUse()` for MCP tool calls.